A hospitality business struggling with its revenue had its historical reporting analyzed by Claude, which picked out the strongest weekends and the weaker ones. The customer success manager who described this called it "so far beyond my typical role as a CSM." She also recalled that Claude's first output from a call transcript and a couple of knowledge-based articles sounded like her own voice and felt like working with a strategic partner. The account comes from HubSpot's Sarah Caruthers, a Senior Customer Success Manager, on Anthropic's Claude product overview.